Respond first, wait for closure second, and touch storage last. That order protects your answers in Enterprise Frontier Safeguards (beta), where your team reports on each Safety Case (Anthropic's request to investigate messages) by writing a response file. Writing the file is not enough, because the workspace's open cases also need to close. If the storage is replaced or removed earlier, the file might go unread by Anthropic. The rule covers both the workspace's safety data bucket and its Case bucket.